**Q: Surely common areas get fewer outbound calling endpoints in Zoom Phone than the account does?**

They get the same number. In the granular OAuth scopes reference of the Zoom plugin for Claude (anthropics/knowledge-work-plugins), the Zoom Phone Outbound Calling table lists six endpoints for each of its four levels, which are account, site, user and common area. Two of the six deal with outbound calling countries and regions: one gets them and one updates them. The remaining four deal with exception rules: list, add, update and delete.

For common areas, that includes "Get common area level outbound calling countries and regions" and "Delete common area level outbound calling exception rule", and the account, site and user levels have matching entries.